Before a quarterly review with a construction client, an accounting manager named Daniel wants a quick pass over the client's cards, bills and expense claims to catch anything odd. Reading each line by hand would take his afternoon.

The NumbersGame Ramp plugin for Claude, which gives accounting firms read-only access to a client's Ramp business, includes a problem sweep. Daniel can ask Claude, "What looks wrong?" The sweep looks for:

- possible duplicates
- personal spend
- unusual amounts
- missing receipts or memos
- overdue bills
- unapplied vendor credits
- stuck reimbursements

Duplicates are flagged as possible ones. The plugin never creates, approves, pays or changes anything in Ramp, so the sweep does not pay an overdue bill, apply a credit or release a reimbursement.